**Filtering Asana tasks by text, dates and custom fields**

Finding Asana tasks by `text`, `assignee.any`/`.not`, `projects.any`/`.all`/`.not`, `sections.any`, `tags.any`, `completed` or `is_subtask` is a premium-only feature, according to Anthropic's asana-api skill in the claude-tag-plugins repository. Date filters cover `due_on` (with `.before` and `.after`), `created_at.*` and `modified_at.*`, and custom fields use `custom_fields.{gid}.*`. Results are ordered with `sort_ascending` and `sort_by`, which accepts `due_date`, `created_at`, `completed_at`, `modified_at` or `likes`. The endpoint is advanced task search:

```
GET /workspaces/{workspace_gid}/tasks/search
```